Comparing the velocity fields of two RNA velocity methods is a step in the veloVI workflow of the scvi-tools skill in Anthropic's bio-research plugin. Two `scv.pl.velocity_embedding_stream` plots appear next to each other on a UMAP. One passes `vkey="veloVI_velocity"` to show veloVI. The other shows the field produced by `scv.tl.velocity(adata, mode="dynamical")` followed by `scv.tl.velocity_graph(adata)`, which is standard scVelo, imported as `scv`.